The on-sale bar, as described by the invention-intake skill in the ip-legal plugin of Anthropic's claude-for-legal repository, reaches beyond completed sales. It also catches offers for sale of a product embodying the invention. The skill gives an example: a response to a request for proposal (RFP) that describes the invention can trigger the bar. The point appears in Screen 4, which covers public disclosure and bar dates.